**Any way to see what a running session is doing without writing code?**

*I've got a `sesn_` ID from our self-hosted Claude Managed Agents server and just want to look over the agent's shoulder. Browser or terminal, either works.*

Both are available. In a browser, open the console on your server, select **Sessions**, and then select the session. One limit applies there: a session that was started with the server API key appears only to administrators.

In a terminal where the `ant` CLI points at your server, pass the session's ID to the connect command:

```bash
ant beta:sessions connect sesn_011CZkZAtmR3yMPDzynEDxu7
```

Substitute your own ID for the example. The console and `ant beta:sessions connect` each show the session's status, so either one tells you whether the session is idle.